**Fixing a glossary entry that merged two terms**

While writing a team glossary for a crossword-generator app built on the Claude API, a junior developer adds one entry called "data settings" and defines it as "where Anthropic keeps things and for how long." A reviewer asks him to split it.

For a Claude Console organization, the kind used for building with the Claude API, these are two subjects:

- **Data residency** is about location. It sets where inference runs, meaning where the model processes a request, and where data is stored.
- **Data retention** is about duration. It concerns how long Anthropic keeps data, and it includes zero data retention.

He rewrites the glossary with two entries. Questions about the place of processing or storage point to data residency. Questions about length of time, and the term "zero data retention," go under data retention.